About $19.14 USD covers 1,000 images at 3840x2160 px on Claude Opus 5.6, which is in the high-resolution tier and charges $4 USD per million input tokens. At 1000x1000 px, that batch drops to roughly $5.18 USD on Opus 5.6 and roughly $1.30 USD on standard-tier Claude Haiku 4.5, priced at $1 USD per million. Each figure is the model's input price applied to the images' visual tokens, the 28×28-pixel patches Claude processes.